**When a summary replaces the whole history**

Partway through a long tool-using task, an agent's token usage crosses a set threshold. A prompt asking for a summary is then added to the conversation as a user turn, and the model writes the summary. The earlier messages are cleared, and work resumes with nothing but that summary as context. Usage is watched turn by turn so that the crossing is detected. This sequence is SDK-based automatic context compaction, provided in the Anthropic Python SDK (0.74.1 or later) by `compaction_control` and explained in a Claude Cookbook recipe published November 24, 2025.